Terraform halts on the Claude API over a workspace mismatch when the credential belongs to one workspace and the provider block names another. The beta Anthropic Terraform provider lets the credential decide, so naming a different workspace in the block makes the run stop instead of redirecting it. Only a non-Admin API key with no workspace scope follows the block's choice, and only with provider 0.2.0 or later. The optional argument at the center of this check is `workspace_id`.